**Per-user sign-in and the other authentication options**

Per-user sign-in, done inside the app, gives each user of Claude Desktop on 3P (a third-party inference provider) an identity at that provider. It is one of four ways to authenticate. The others are a credential helper, the organization's own authenticating proxy or gateway, and a shared key. A shared key can be a bearer token, a service account key, or an API key. It gives users no individual identity at the provider and is meant for a proof of concept with a single team. Static keys and bearer tokens aren't offered in the Enterprise Admin Console.